**Two kinds of agents in Shopify's Black Friday story: a comparison**

The listing for the December 3, 2026 webinar "Engineers, agents, and Black Friday: what Shopify learned at peak" describes AI agents in two separate roles, one on each side of the platform.

| | Agents that shop | Shopify engineers' own agents |
|---|---|---|
| Whom they work beside | The customers of Shopify's merchants | Shopify's engineers |
| What the listing says they do | Shop alongside those customers "this year" | Review deploys and suggest load tests |
| Setting | Black Friday, when millions of merchants run their biggest weekend on Shopify | The nine months that engineers spent getting the platform ready |

A deploy is a release of code changes, and a load test checks a system under heavy traffic.

The announced topics concern the engineering side. One covers how to keep engineers and agents merging code through a deploy freeze, a period when releases are held back, without putting the peak at risk. A second addresses trust: how to test an AI tool against your team's past decisions before you trust it with new ones. A third draws the boundary between agents and humans, covering where agents earned their place in peak preparation and where a person still has to make the call.

The remaining topic mentions no agents at all. It is how to break your systems on purpose, months before your customers can.